**The `:"agent.message"` event (Claude Managed Agents, Ruby SDK)**

An `:"agent.message"` event carries the text that the agent produces during a Managed Agents session, which the Ruby SDK exposes under `client.beta.sessions`. Its `content` is a collection of blocks, and each block's `text` holds the words. A loop displays the output by iterating over those blocks and printing them.

```ruby
stream = client.beta.sessions.events.stream_events(session.id)

stream.each do |event|
  case event.type
  in :"agent.message"
    event.content.each { |block| print block.text }
  else
    # ignore other event types
  end
end
```